To run a build on a project that sits on a USB stick, a Windows user of Claude Desktop on third-party (3P) should first copy the project's files into a local folder. Attaching the folder on the stick gives the agent file tools but no shell access. The same limit covers an SD card, since the sandbox VM leaves all removable drives unmounted.